The claude-tag-oncall charts reference, `references/charts.md`, tells Claude to keep more than the finished image. The data tables and the render script are saved beside the PNG, and a scratch directory is an acceptable place for them. The stated purpose is that a "re-render to now" later in the incident is cheap.